Four settings have to be placed in the environment to configure Zoom's Claude-powered Team Chat sample. `ANTHROPIC_API_KEY` holds the API key for Anthropic. `ZOOM_CLIENT_ID` and `ZOOM_CLIENT_SECRET` hold the Zoom client ID and client secret, and `ZOOM_BOT_JID` holds the bot's JID. The partner-built Zoom plugin's `samples.md` file gives this set of variables for zoom-chatbot-claude-sample.